**Before and after: switching a writing assistant into "editor mode" on Claude Haiku 5.5**

A writing app on `claude-haiku-5-5`, a model with preserved thinking, lets users switch from drafting to editing. The switch arrives after three turns, each of which carries a thinking block. Because the app sends that thinking back, the Claude API runs a prefix check, comparing `system`, `tools` and the earlier messages ahead of each block.

**Before: the system prompt is rebuilt**

```text
system (rewritten for editor mode), tools
message 1 -> thinking 1: invalid
message 2 -> thinking 2: invalid
message 3 -> thinking 3: invalid
message 4 -> thinking 4: valid
```

An edit to `tools` would give the same picture. A second attempt slipped the mode into turn 2's message, which saved thinking 1 and still invalidated thinking 2 and 3.

**After: the change is appended**

```text
system (original copy), tools
message 1 -> thinking 1: valid
message 2 -> thinking 2: valid
message 3 -> thinking 3: valid
message 4, added -> thinking 4: valid
```

The corrected version separates two kinds of update. The current mode is a value that changes during the conversation, like a date, so it is stated in the newest turn. The app's own editing instructions are appended as a system message, which is an entry in `messages` with `role: "system"`, and `system` itself is never touched again.

This pattern covers instructions that the developer writes. Text that other people can edit is an exception and needs different handling, so the team did not route such text through the system message.